**What the MCP Inspector's Prompts tab shows**

The Prompts tab of the MCP Inspector displays the generated messages that a Model Context Protocol (MCP) prompt would send to Claude. With that output in view, a developer can verify two things: that parameter interpolation, the insertion of argument values into the prompt text, works correctly, and that the prompt contains all the necessary instructions.